A researcher who steps away from an analysis and returns later may find that the data Claude had loaded is no longer in memory. This can happen in Claude Science, the research plugins used in Claude chats, because an idle chat may have its in-memory data cleared. Continuing the same chat is enough for Claude to be able to reload it.